Six kinds of tool can feed an Enterprise Search digest, each written as a placeholder: `~~chat` for channels, DMs and mentions, `~~email` for inbox, sent mail and threads, `~~cloud storage` for recently modified shared docs, `~~project tracker` for tasks, `~~CRM` for opportunity updates and account activity, and `~~knowledge base` for recently updated wiki pages. CONNECTORS.md in the plugin explains the placeholders and the connected tools. Finding out which of these MCP sources are connected is a step of the digest skill in Anthropic's Enterprise Search plugin, done the way the plugin's search command does it.